**Reading a cited block range correctly**

Suppose a Claude Messages API citation gives a block range starting at 2 and ending at 3. It covers only the third block, because counting begins at 0 and the end value is excluded. The end always exceeds the start, and for a lone block it exceeds it by exactly one. These rules govern the `start_block_index` and `end_block_index` fields of the `content_block_location` citation type, which appears in a text block's `citations` array.